RBAC Roles (role-based access control roles) in the beta Claude organization API restrict connector use for one group only: members whose organization role is `managed`. A `managed` member can use a connector when any one of the RBAC Roles they hold grants it. A role's grant does not override the connector's own settings, since the connector's `enabled` switch and its `tool_policies` still apply.